**Q: I write nearly everything in Markdown, and I'd like Claude to put my notes into xTiles. Which tools in the xTiles plugin work from Markdown?**

Six of the tools on the xTiles plugin's Claude marketplace listing create content from Markdown. One creates a project, `xtiles_create_project_from_markdown`, and one creates a view, `xtiles_create_view_from_markdown`. The remaining four create tiles, and their names differ in the ending:

```
xtiles_create_tiles_from_markdown_by_view
xtiles_create_tiles_from_markdown_in_view
xtiles_create_tiles_from_markdown_in_my_planner
xtiles_create_tiles_from_markdown_in_project_planner
```

Two of those endings refer to a view (`by_view` and `in_view`), and two refer to a planner (`in_my_planner` and `in_project_planner`). The plugin's only other create tool, `xtiles_create_tasks`, has no Markdown in its name.